A decision that later proves mistaken can still have a written record; the way to handle it is to add a "superseded by" link to that record. Brevity matters as well, with a single page preferred over five. Both points concern Architecture Decision Records (ADRs), the format for documenting important decisions, and both come from the decision documentation tips in the stakeholder-update skill that ships with Anthropic's product-management plugin.